A real-estate listings monitor lets each customer choose a Claude model from a dropdown. The team is adding a mode in which Claude clicks through listing sites, and the dropdown must show only models that can do it.

That mode uses the browser use tool on Claude Platform, enabled with a `browser_toolset_20260801` entry in the `tools` array of a Messages API request. It supports these 14 models:

- Fable: `claude-fable-5-2`, `claude-fable-5-1`, `claude-fable-5`
- Mythos: `claude-mythos-5-2`, `claude-mythos-5-1`, `claude-mythos-5`
- Opus: `claude-opus-5-6`, `claude-opus-5-5`, `claude-opus-5`, `claude-opus-4-8`
- Sonnet: `claude-sonnet-5-6`, `claude-sonnet-5-5`, `claude-sonnet-5`
- Haiku: `claude-haiku-5-5`

The team can filter the dropdown against those IDs whenever the mode is on. The only supported Haiku model is `claude-haiku-5-5`, and `claude-opus-4-8` is the only entry with a version 4 number.